An esports league's administrator fell for a phishing message, and the same stolen session may have revealed an automation key. Two engineers disagree about which cleanup comes first for the link between Claude and the match-statistics servers.

Their research preview MCP tunnel in Claude Enterprise says "Use connect tokens for this tunnel," and the sequence is the same for one that shows a **Beta token**. With both a Tunnels API key and an Owner's account (or a cluster or host) possibly exposed, the order is fixed:

1. An Owner revokes each active key on the **Tunnels** page with **Manage keys** under **Tunnels API**.
2. The team responds to a compromised MCP tunnel.
3. The team follows the exposed-key case. An Owner rotates each tunnel's Beta token, which disconnects the clients using it, and contacts the Anthropic account team. A tunnel marked "This is a beta tunnel" follows the beta tunnel steps, and each tunnel is checked.